**When my Zoom web meeting component is torn down, I assume I should remove its listeners as well as leave the meeting. Correct? And is there anything to check before releasing an update?**

Correct. For a Zoom Meeting SDK Web app, the preflight runbook in the partner-built Zoom plugin for Claude says to leave the meeting and release SDK resources cleanly, and to remove listeners and subscriptions during component or app teardown. On the release question, the same step, titled "Confirm Cleanup + Upgrade Posture," tells you to re-check the quarterly version enforcement windows before release updates. Cleanup and upgrade readiness are therefore reviewed together as the runbook's fifth check.